**A teammate insists that dropping Claude Fable 5 from its default effort to `medium` always hurts accuracy. Did Anthropic measure that?**

Anthropic measured it, and on four benchmarks the results contradict "always". With Claude Fable 5 on WideSearch, DeepWideSearch, BrowseComp and GDPval, `medium` effort matched the accuracy of the default effort at about 70% to 87% of the default's cost. The default bought nothing measurable over `medium` on any of the four.

Effort is the Claude API setting, chosen per request, that exchanges cost for intelligence. In these runs, a task costing $1.00 USD at the default would correspond to roughly $0.70 to $0.87 USD at `medium`. The finding is specific to Claude Fable 5 on these benchmarks, so confirm it on your workload.